**Q: I hide my app's "always allow" button when `canUseTool` passes `suppressAlwaysAllowRule: true` for connector tools that the org requires approval for. That still works, right?**

No, that behavior was withdrawn. Version 0.3.292 of the TypeScript Claude Agent SDK changed `canUseTool` options to carry `suppressAlwaysAllowRule: true` for connector tools that an organization set to require approval, so that hosts could hide their "always allow" choice. Version 0.3.300 reverted the change.

Your logic matches releases from 0.3.292 up to, but not including, 0.3.300. Once you are on 0.3.300, don't expect an organization's require-approval setting on a connector tool to produce `suppressAlwaysAllowRule: true` in the `canUseTool` options.